**Strict tool use: two kinds of mismatch**

With strict tool use (`strict: true`) on the Claude API, a call can fail to match in two ways. Its input might not fit the tool's schema, or it might name a client tool that isn't in the request. On models later than Claude 5.5, the response can then hold fewer tool calls than you expect, and no error is raised. Rarely, the response stops with `schema_enforcement_failed`; throw that response away and run none of its calls.